# Worked example: planning a 76-word talking-head video with QuickDesign

Suppose a user gives an agent a creator selfie and a 76-word casual review script. The agent follows the UGC video pipeline of the QuickDesign skill (anthropics/claude-plugins-community), which generates a video as a series of Seedance 2.0 R2V (reference-to-video) segments.

**Segment plan.** A Seedance 2.0 segment lasts an integer 4–15 seconds and holds about 30 words at 2 words per second. The script is cut at sentence or beat boundaries, without padding, and the closing segment may be shorter. If the sentences break at 30, 30 and 16 words, the plan is 15s, 15s and an 8s call to action.

**Transition style.** A casual review falls under plain talking-head UGC, the pipeline's default. The selfie is the single reference image for all three segments, so there are no image edits or angle changes. Each prompt gets its own action beat, and the skill counts on Seedance 2.0 varying gesture, gaze and micro-pose enough for the cuts to look deliberate.

**Prompts.** None of the three contains camera-motion verbs such as "slowly zooms in", "pulls back" or "static hold". The skill's reason is that Seedance 2.0 R2V produces breathing, head turns and gestures on its own.

**Generation.** Segment 1 comes first:

```bash
quickdesign video generate \
  --provider seedance \
  --reference-image <seg1-ref.png> \
  --aspect-ratio 9:16 --duration <Ns> --resolution 1080p \
  --wait -o <seg1.mp4> \
  -p '<prompt using @Image1 reference syntax>'
```

Its audio is then extracted and passed as `--reference-audio` to segments 2 and 3, which enforces voice continuity. The three clips are finally concatenated with ffmpeg `-c copy`.